Realm setup, the first stage of configuring Keycloak for workload authorization grants from self-hosted Claude Managed Agents, happens once for each MCP server. Two repeatable procedures follow it. The scope steps run for every scope of the MCP server and run again whenever a new scope appears. The agent steps do the same for agents. A Keycloak administrator carries out all three stages and changes only the settings that the steps name, leaving every other Keycloak default at its original value.